**Our Rust service already exports OpenTelemetry traces. Can calls to the Claude API appear in them without my wrapping each one?**

Yes. The Anthropic Rust SDK, which is in beta, adds OpenTelemetry spans when you enable the Cargo feature `opentelemetry-0_33`. Copy the name carefully, because it has a hyphen after `opentelemetry` and an underscore between `0` and `33`:

```bash
cargo add anthropic --features opentelemetry-0_33
```

A span is the record of one operation in a trace. Once the feature is on, the SDK emits one span per request and sends it to the OpenTelemetry tracer provider that your application registers. For the setup code, look up `telemetry` in the crate's reference at https://docs.rs/anthropic.